# Worked example: two document subpoenas from an unfamiliar lawsuit

Suppose a company receives two civil subpoenas for documents, both from one lawsuit in which it is not a party. In-house counsel runs `/subpoena-triage`, a skill in the litigation-legal plugin of Anthropic's claude-for-legal repository. This is what the skill's instructions call for.

**Extracting the fields.** For each subpoena, Claude records the issuing authority (court, agency or counsel), the issuing party and the case caption. It numbers the document categories sought. It computes the response and objection deadline from the date served, notes the production date, and identifies the geographic scope in terms of custodians, locations and systems. It also names the custodian of record, the person who acts as the company's witness or signatory. The field for testimony topics (Rule 30(b)(6) designations) applies only to depositions, so it is not needed here.

**Cross-checking the portfolio.** The caption is unrecognized, so Claude captures the parties and logs a standalone inbound item. Because the two subpoenas share a case, they are flagged as coordinated issuance, since one response strategy may cover both.

**Sizing the burden.** Claude considers the custodians implicated, the systems searched and the time period, then chooses a rough volume of small, medium, large or extreme. As a third-party responder the company may have cost-shifting available, a point to be checked against the forum's rule researched in the skill's Step 0.

**Planning compliance.** Companies often produce part of what is requested even while objecting. The plan sets out the likely scope of production after objections, the custodians and systems to search, and the date range. It says who reviews for privilege (the in-house team, outside counsel or contract reviewers), gives the production format per the subpoena or a negotiated protocol (TIFF plus load file, native or PDF), and lists the privilege log's format and fields.